Rania runs payments for a small online shop, and she has watched Claude Code build curl commands with a live key pasted right in. She wants those keys stripped out automatically while the commands still run.

A Claude Code hook does this. A hook is deterministic code that runs at a fixed point in the loop, and a PreToolUse hook fires before a tool call. She registers one with the `Bash` matcher in `.claude/settings.json`, pointing at `.claude/hooks/redact-secrets.sh`. The bash script needs `jq` and must be made executable with `chmod +x`:

```bash
#!/bin/bash
jq 'if (.tool_input.command // "" | test("sk_live_\\w+")) then {
  hookSpecificOutput: {
    hookEventName: "PreToolUse",
    permissionDecision: "ask",
    permissionDecisionReason: "Replaced a live key with a placeholder",
    updatedInput: (.tool_input | .command |= gsub("sk_live_\\w+"; "REDACTED"))
  }
} else empty end'
```

Any `sk_live_` key becomes `REDACTED`, and Rania approves the rewritten command before it executes. Running `/hooks` confirms that the hook is registered.